**Q: I got a 409 saying `plugin_name_taken` when uploading. How do I figure out what's already using my name?**

Look in the error's `details`. A Plugin's `name` must be unique within its marketplace, so Create Plugin (`POST /v1/organizations/plugins`) in the Claude Plugins API, available to Claude Enterprise organizations, returns a 409 with `error_code` `plugin_name_taken` when the name is already taken there. When a Plugin holds the name, that Plugin's ID appears in `details.plugin_id`. The ID is promised only in that case, so don't assume the field is always filled.

The name comes from the manifest `.claude-plugin/plugin.json`, so that is where to pick a different one. The conflict can also be your own earlier upload: retrying a create that returned a 503 `registration_pending` produces `plugin_name_taken`.